When the tools connected to an incident channel change, a team running Anthropic's On-Call Kit should regenerate its capability-to-connection map, as the instruction "Regenerate when connections change." directs. The map is a generated file. It comes out of Phase 0 (Discover) of `oncall-setup`, which fills in the placeholders of `templates/STACK.md` in the anthropics/oncall-kit repository. The output is `STACK.md`, which binds capabilities like `logs` and `code` to real tools.